Priya maintains an internal support agent, and the stored login it uses for a ticketing tool needs a new label. She knows which vault holds the entry but isn't sure how to address that one record in a request.

The Claude API has a beta endpoint for this, Update a Credential. A credential is a set of authentication settings stored in a vault, and the endpoint edits one that already exists. It uses the POST method, and two IDs go in the path:

```
POST /v1/vaults/{vault_id}/credentials/{credential_id}
```

`vault_id` identifies the vault that contains the credential, and `credential_id` is the unique identifier of the credential to change. Priya needs both values, which look like `vlt_011CZkZDLs7fYzm1hXNPeRjv` and `vcrd_011CZkZEMt8gZan2iYPQfSkw`. She sends the header `anthropic-beta: managed-agents-2026-04-01` with the request and puts the changes in a JSON body.